Before estimating a ticket titled "stop pasting a Claude key into GitHub secrets," the lead developer of a birdsong-identification app wants to know how many moving parts the job has.

The Claude Platform feature is workload identity federation (WIF), in which a GitHub Actions job exchanges its own token for access as a service account. The Admin API sets it up in four Python calls under `client.beta.organization`:

1. `service_accounts.create` makes the identity that the job will use.
2. `federation.issuers.create` registers GitHub Actions as the token issuer.
3. `federation.rules.create` links the two by referencing the issuer's ID and the service account's ID.
4. `service_accounts.workspaces.add` puts the service account in the rule's workspace.

Step 4 is skipped when the rule uses the Default Workspace, because the service account is already there. All four calls need an `org:admin` OAuth token in `ANTHROPIC_AUTH_TOKEN`; these endpoints reject API keys.